**Decision guide: matching a request to a component of Beauty Salon CRM by MakeBox**

Beauty Salon CRM by MakeBox is a plugin for Claude that serves hair, nail, lash and barber salons. It contains several named components, each with its own purpose. These questions separate four of them.

**Is the question about getting the plugin to work?** Then it belongs to account-and-setup. This component explains the three requirements, which are the MakeBox account, its plan and a CRM (the system that holds client records). Someone who has neither GoHighLevel nor another CRM yet is a typical case, and so is someone asking how to begin or how to connect a location.

**Has a client reported a physical symptom after a service?** The match is client-had-a-reaction. The symptoms it covers are burning, itching, swelling, a rash, blisters, sore eyes and trouble breathing, and the services range from color, bleach, lash, nail and wax appointments to any other salon service.

**Is it about the calendar?** Use salon-bookings, which lays out the salon's day or week stylist by stylist and looks for open times. Booking, moving and cancelling a visit each happen after approval.

**Does no other installed skill fit?** That is the condition for more-gohighlevel-tools. It deals with any part of GoHighLevel other than salon work, either reading it or changing it, and it also shows the full range of what MakeBox can do in GoHighLevel.